An `advisor_redacted_result` block in a Claude Sonnet 5.6 response holds the output of the advisor tool, which is in beta on the Claude API. Its contents are encrypted. A developer who sees this block shouldn't try to parse, display or log the advice text from it, because application code can't read what the advisor model said to Claude Sonnet 5.6.